Working alone on a Claude app from his laptop, Marcus wants to match requests to tools by meaning, but he would rather not add another remote call to every lookup. The Claude Cookbook's Python recipe "Tool search with embeddings" suits him: it turns tool descriptions into embeddings (vectors that capture meaning) with SentenceTransformer's `all-MiniLM-L6-v2`, chosen for three reasons. The model is lightweight and fast, using 384 dimensions versus 768+ for larger models. It runs locally without requiring API calls. It is also sufficient for tool search.

```python
from sentence_transformers import SentenceTransformer

embedding_model = SentenceTransformer("sentence-transformers/all-MiniLM-L6-v2")
```

One network step remains for the embedding model: it is downloaded from HuggingFace on first use. If Marcus later finds the matches too loose for his library, he can experiment with larger models for better accuracy.